**Environment key: client, worker, or both?**

Both. For a self-hosted Claude Managed Agents sandbox, one `sk-ant-oat01-...` environment key is passed twice: once to the SDK client and once to `EnvironmentWorker`, the helper that polls for work, dispatches it and executes tools.

| Where | Python | TypeScript |
|---|---|---|
| Client | `auth_token=` | `authToken` |
| `EnvironmentWorker` | `environment_key=` | `environmentKey` |

The client half looks like this in Python:

```python
import os
from anthropic import AsyncAnthropic

environment_key = os.environ["ANTHROPIC_ENVIRONMENT_KEY"]
client = AsyncAnthropic(auth_token=environment_key)
```

Reuse that same `environment_key` variable as the `environment_key=` argument when you construct the worker. No second credential has to be generated for it. Store the key in a secrets manager and rotate it on exposure.